**Q: I underwrite revolver renewals and want Claude's help end to end. Is it all done in one chat, and does Claude approve or decline the deal?**

The credit memo workflow uses three surfaces. It begins in a conversation with Claude in Claude Cowork, where Claude does the ratio analysis and checks the borrower against your credit policy. Cell edits to the spread (the Excel workbook holding the borrower's financials and ratios) happen next, in Claude for Excel with the workbook open. Finally, you open the memo template in Claude for Word, which drafts the credit memo.

The approval stays with you. Claude pulls the spreads and runs the ratios, and you make the credit decision, including calls such as whether a covenant breach warrants a waiver request or a covenant reset.